Step 4, sending the enrollment link, has two parts on the Claude Platform path where a vendor's customers (end customers) apply to Anthropic for zero data retention (ZDR). The vendor shares the "Apply from a vendor's link" guide so the customer can gather what the application asks for, then creates an enrollment link for the customer's user profile. Only an admin of the customer's Anthropic organization can apply. A customer with no organization creates one from the link, and one that Anthropic already approved links the user profile without applying again.